A data analyst needs to look up a single customer in the morning and process a very large batch of records in the afternoon. He knows that several tools can talk to Microsoft Dataverse, and he does not want to memorize which suits which job.

According to the Microsoft Dataverse plugin's listing in the Claude plugin marketplace, the coding agent automatically selects the tool for each task, which removes manual tool selection. The listing gives this division:

- MCP handles straightforward reads and writes.
- The Python SDK handles high-volume operations and analytics.
- The Dataverse CLI handles data-plane commands and MCP proxying.
- The PAC CLI handles solution and tenant operations.

By that division, his morning lookup is a straightforward read that belongs to MCP, and his afternoon batch is a high-volume operation that belongs to the Python SDK.